**How a Zoom Phone Integration Is Layered**

The partner-built Zoom plugin in Anthropic's knowledge-work-plugins GitHub repository is a Claude plugin for planning, building and debugging Zoom integrations. Its phone skill describes a Zoom Phone integration as a chain of four components, running from the person handling calls down to the server.

At the top is the user or agent UI. It exchanges postMessage events with the Smart Embed iframe, the embedded Zoom Phone frame served from applications.zoom.us. That iframe hands an event stream and call controls to the third component, a CRM web app. The CRM web app has two jobs in this design: it serves as the event bridge, and it holds UI state.

The fourth component is the backend API layer, which sits beneath the CRM web app. The skill attaches one rule to the link between them: the OAuth token stays on the server only. From the backend, the architecture branches in two directions. One branch goes to the Zoom Phone REST APIs, which cover call history, call handling and contacts. The other is a webhook endpoint for `phone.*` events.

Two prerequisites open the skill's lifecycle for such an integration. The first, called Provision, is that the account has Zoom Phone, with SMS enablement as an option. The second, called Authorize, is that an OAuth app has been installed and scoped for the Phone operations the integration requires.